**Q: We want Claude in Excel, Word, PowerPoint and Outlook. I assume a single manifest covers all four?**

It doesn't; you need two files. The manifest builder in the claude-for-msft-365-install plugin takes a host argument and generates one file per host. The `office` host covers Excel, Word and PowerPoint and uses the template `pivot.claude.ai/manifest.xml`. The `outlook` host covers Outlook mail and calendar and uses `pivot.claude.ai/manifest-outlook-3p.xml`. Microsoft's schemas are the reason for the split: Excel, Word and PowerPoint share the `TaskPaneApp` schema, whereas Outlook uses the distinct `MailApp` schema and so needs a template of its own. For your rollout, run `build-manifest.mjs` once with `office` and once with `outlook`.